**Q: Can I gate a deployment on workflow events alone? The plan is to ship when every phase has ended and the run says `completed`.**

Those events don't show that the work succeeded. In Claude Managed Agents (beta), `result.type: "completed"` on `workflow_run.status_ended` means that the dynamic workflow finished, which isn't a sign that its work passed. The phase events, `workflow_run.phase_started` and `workflow_run.phase_ended`, tell you which phase is open and not whether that phase's work finished.

The "every phase has ended" condition has its own flaw. A run can complete although some phases in its `phases` list never started, and nothing is sent for those, so the gate could wait forever. Judge success from the work product itself.